**Q: We're giving Anthropic access to an Azure Key Vault key for Claude encryption. I figured its use of the key gets logged automatically. True?**

It isn't automatic. For a vault that holds a Claude customer-managed encryption key (CMEK), the audit trail depends on a diagnostic setting that you configure on the vault. The setting must cover the `AuditEvent` log category. If the vault has no such diagnostic setting, Anthropic's key operations leave no audit trail.

Treat this as a prerequisite for both Claude Platform and Claude Enterprise. Check that the vault has the `AuditEvent` diagnostic setting before you create the key and grant Anthropic's application access to it, so that logging is in place by the time Anthropic uses the key.